A market researcher collects links to charts in news articles. Her current routine is to save each chart to disk by hand before her LlamaIndex script can ask Claude about it, and the saving takes longer than the analysis.

LlamaIndex offers `load_image_urls`, a helper that converts a list of web addresses into image documents, the objects that its `AnthropicMultiModal` class accepts. The Claude Cookbook "Multi-modal" notebook from March 8, 2024 applies it in Python to a benchmark screenshot hosted online:

```python
from llama_index.core.multi_modal_llms.generic_utils import load_image_urls

image_urls = [
    "https://venturebeat.com/wp-content/uploads/2024/03/Screenshot-2024-03-04-at-12.49.41%E2%80%AFAM.png",
]
image_url_documents = load_image_urls(image_urls)
```

The helper comes from `llama_index.core.multi_modal_llms.generic_utils`. She fills `image_urls` with her own links and passes `image_url_documents` to `AnthropicMultiModal.complete` as the `image_documents` argument, along with her prompt.